**Comparison: create and delete tools in Qlik MCP for Claude**

Qlik MCP is the integration offered through the Qlik listing in the Claude Marketplace. One capability the listing describes is managing governed assets, with glossary terms, master dimensions and measures as its examples, together with end-to-end lineage tracing. Many of the tools follow a regular naming scheme: the prefix `qlik_`, then a verb, then the kind of object.

Several object types have a matching create tool and delete tool:

| Object | Create tool | Delete tool |
|---|---|---|
| Dimension | `qlik_create_dimension` | `qlik_delete_dimension` |
| Measure | `qlik_create_measure` | `qlik_delete_measure` |
| Data product | `qlik_create_data_product` | `qlik_delete_data_product` |
| Automation | `qlik_create_automation` | `qlik_delete_automation` |
| Bookmark | `qlik_create_bookmark` | `qlik_delete_bookmark` |

A further creation tool, `qlik_create_data_object`, has a name close to `qlik_create_data_product`, but the two are listed as separate tools.

The glossary tools are arranged differently from the pairs in the table. Four of them create something, each naming a different object:

- `qlik_create_glossary` names the glossary itself.
- `qlik_create_glossary_category` names a category.
- `qlik_create_glossary_term` names a term.
- `qlik_create_glossary_term_links` names term links.

Alongside these is `qlik_delete_glossary_term`, which forms a pair with `qlik_create_glossary_term`.

Each kind of governed asset that the listing mentions therefore has a create tool and a delete tool carrying its name. Glossary terms are covered by the term pair, and dimensions and measures by the first two rows of the table.